**`detachedToolCall` in `tool_use_result` (TypeScript Agent SDK)**

`{ detachedToolCall: true }` is the `tool_use_result` value on the user message carrying a WebFetch or WebSearch call's `tool_result` when Claude Code moved that call to the background to deliver a `'now'` priority message. It requires Claude Code v2.1.287 or later. The call is still running, and Claude receives its result when it finishes. A second `tool_result` for that `tool_use_id` never follows, so an app that draws a row per tool call should mark the row as moved to the background on this message.

```typescript
function isDetached(message: SDKUserMessage): boolean {
  const result = message.tool_use_result as { detachedToolCall?: boolean } | undefined;
  return result?.detachedToolCall === true;
}
```